# How REVIEW.md organizes code review in anthropic-sdk-python

The Anthropic SDK for Python, kept in the GitHub repository anthropics/anthropic-sdk-python, gives Python applications access to the Claude API. The repository's REVIEW.md holds instructions for reviewing pull requests (PRs). It sorts findings into two groups: issues to report as "Important", alongside functional bugs, and issues to leave unreported.

Ownership of the file is split. A generator writes everything except one part, headed "This repository's own rules", which holds the rules for reviewing the repository's hand-written code. A change anywhere else in REVIEW.md belongs in the generator.

The generated part opens with broad rules. A violation of the repository's `CLAUDE.md` is Important, and the reviewer quotes the rule that was broken. A new public name, parameter or option is Important when the PR description does not list it. So is a behavior change that still applies with the PR's feature switched off. Comments count as well: one that restates the code is reported, and so is one that runs past three lines on a symbol that is not public.

The repository's own rules have a separate list of things to leave alone. A reviewer does not report a platform client constructor argument missing from `copy()` when `__init__` only uses that argument to derive another one, such as `base_url`. An `Args:` block in an `__init__` docstring that repeats the async twin's `__init__` goes unreported, as does `from anthropic` in a docstring's example code.